**Plain variable or signed token**

Farid has two jobs this week. He must pick a machine image per requester, and he must let a secrets service on another host decide whether to answer a Claude Code session. His draft forwards one email string to both.

Claude Code self-hosted environments (public beta on Team and Enterprise plans) provide a separate source for each job. Plain creator-identity variables, such as `CLAUDE_RUNNER_ACCOUNT_ID` in the `spawn-runner` hook, are for orchestrator-side decisions like selecting an image. `CLAUDE_CODE_SESSION_ACCESS_TOKEN`, a JWT signed by Anthropic, is for a downstream service that needs independent cryptographic proof rather than trusting the runner's environment. The session presents it as a bearer credential:

```bash
curl -H "Authorization: Bearer $CLAUDE_CODE_SESSION_ACCESS_TOKEN" https://secrets.internal.example
```

By default, a session behind a self-hosted Agent Proxy gets a token that works only through the proxy, which services can't verify. Farid therefore registers the runner directly.